Break-even for Claude prompt caching depends on the TTL (time to live). The figures below are multiples of base input price and assume that a cache read costs about 0.1×.

| TTL | Requests | Cached cost | Uncached cost |
|---|---|---|---|
| 5-minute | 2 | 1.25× + 0.1× = 1.35× | 2× |
| 1-hour | 3 | 2× + 0.2× = 2.2× | 3× |

Three requests is the minimum for the 1-hour TTL. The read price isn't the same on every Claude model, and a cheaper read moves both break-evens proportionally.